Marcus, a graduate student who looks after his lab's analysis code on GitHub, is writing his first workflow step that hands Claude a task automatically. He wants to know how little YAML that takes.

A basic Claude Code Action automation step has a `uses:` line naming `anthropics/claude-code-action@v1` and a `with:` block holding two inputs. The `prompt:` input carries the task instructions, often written as a multi-line `|` block. The `anthropic_api_key:` input reads the key from a GitHub secret through `${{ secrets.ANTHROPIC_API_KEY }}`.

```yaml
- uses: anthropics/claude-code-action@v1
  with:
    prompt: |
      Please provide a thorough review of this pull request.
      Pay extra attention to test coverage.
    anthropic_api_key: ${{ secrets.ANTHROPIC_API_KEY }}
```

Because the step supplies a `prompt`, the action runs in automation (agent) mode and executes immediately, so nobody in the lab has to write an @claude mention first.